Claude Sonnet 5.5 is measured against Claude Sonnet 5 in the Anthropic guide "Prompting Claude Sonnet 5.5." The guide names eleven areas of difference: effort calibration, initiative and scope, running without up-front thinking, JSON output on reasoning tasks, user-facing progress updates, tool use in chat, mid-turn user messages, verification on coding tasks, tool-call handling, complex visual inputs, and safeguard refusals. It is meant to be read before the general prompting techniques.